Having installed `Anthropic.Vertex`, a developer at a restaurant menu translation service learns that her company uses the Anthropic managed offering of Claude Models on Google Cloud. The package she picked serves the Google managed one. For the Anthropic managed offering, the Anthropic C# SDK provides `AnthropicGoogleCloudClient`, which lives in the `Anthropic.GoogleCloud` package. This client is in beta. She also has to say which workspace to use, and two routes are open. She can set `WorkspaceId` on a `GoogleCloudClientOptions` value, which is optional, or she can set the `ANTHROPIC_GOOGLE_CLOUD_WORKSPACE_ID` environment variable. If the workspace ID should stay out of the translation service's code, the environment variable is the route to take.